**What can I show in an approval dialog besides the tool's name?**

*"Claude wants to use Edit" tells my users nothing. I'm building on the Claude Agent SDK and want them to see what will happen.*

Read the `input` object, the second argument of the `canUseTool` callback. It holds the parameters that Claude is passing to the tool, and the fields depend on the tool:

| Tool | Input fields |
| - | - |
| `Bash` | `command`, `description`, `timeout` |
| `Write` | `file_path`, `content` |
| `Edit` | `file_path`, `old_string`, `new_string` |
| `Read` | `file_path`, `offset`, `limit` |

For an `Edit` request, display `file_path` along with `old_string` and `new_string`. For `Bash`, display `command`, and `description` when it is present. The user can then decide whether to allow or reject the action.